Reviewing what customers said to a support chatbot calls on `chatbase_search_conversations`, `chatbase_export_conversations` and `chatbase_update_conversation`, with export disabled until the user permits it. Help desk work draws on `chatbase_list_tickets`, `chatbase_create_ticket_message` and `chatbase_update_ticket`. Alongside these six sit `chatbase_chat`, `chatbase_open_app` and `chatbase_whoami`. Every one of these tools is offered to Claude by the Chatbase MCP server, the plugin for the Chatbase AI customer support platform in the Claude marketplace.